During code review, Hana notices that a teammate's Terraform block for listing connected buckets names no beta flag at all. She wonders whether the request will be missing the header value it depends on, and where an extra one would go.

The `anthropic_beta_external_storages` data source in the Anthropic Terraform provider (public beta) always sends `efs-2026-10-01` in the `anthropic-beta` header, so her teammate has nothing to add for it. The optional `betas` argument, a List of String, carries further values. They are sent in addition to `efs-2026-10-01` and in addition to the `betas` set on the provider itself; they do not replace either.

```hcl
data "anthropic_beta_external_storages" "all" {
  betas = ["<extra-beta-value>"]
}
```

With this block the header holds `efs-2026-10-01`, the provider's `betas` and the extra value.